**Questions and answers about Claude Code's /goal command**

*What problem is `/goal` meant to solve?*
It addresses the need to keep giving Claude instructions during a task. With `/goal`, a Claude Code user states a completion condition, meaning the outcome that marks the work as finished. Anthropic's Claude changelog describes the benefit as "letting you step away instead of needing to continually instruct Claude."

*How can a user tell how much work has gone into a goal so far?*
An overlay tracks the run while it is under way. It displays how much time has elapsed, how many turns have been taken, and how many tokens have been used. Someone who stepped away and comes back during the run can read those three numbers there.

*Is the command limited to interactive sessions?*
No. Interactive sessions are one of three supported ways to use it. The command also works with the `-p` flag, and it works over Remote Control.

*Where was the command announced, and how was it categorized?*
The announcement was an entry in Anthropic's Claude changelog under the title "Set a goal and Claude Code keeps working until it is met". Among the entry's labels, Surface was given as CLI, which stands for command-line interface, and Department was given as Engineering.